Per-tool permissions of a Connector (a remote MCP server an organization has added) appear as entries holding `tool_name` and `max_permission`, for example `"max_permission": "allow"`. Those entries make up `tool_policies`, one of thirteen fields in the example 200 response of the Claude API's Get Connector endpoint. The others are `id`, `type`, `name`, `url`, `enabled`, `managed_auth`, `installation_source`, `directory_connector`, `created_at`, `created_by`, `updated_at` and `updated_by`. Get Connector belongs to the Connectors API, a beta restricted to Claude Enterprise that excludes HIPAA-readiness-enabled and Claude Platform (Claude Console) organizations.